A librarian named Odette made an event poster in Canva with pale lettering over a photograph. An older patron told her that he could not read the date. She wants the layout checked for this kind of problem before she makes the next batch.

The Canva Design Skills - Automations.app plugin in the Claude marketplace includes a skill for this, named canva-accessible-layout. Automations.app, which makes the plugin, lists the skill's job as auditing a Canva layout for four things: readable text, contrast, structure and alternatives. The patron's complaint falls under the first two, since faint letters on a busy photo are a matter of both readability and contrast. The same audit also covers structure and alternatives. Odette adds the plugin with Add to Claude on its marketplace page, and canva-accessible-layout is among the skills included.